A senior attorney tells new hires that the team's liability cap is 12 months, yet she suspects many deals close higher. She wants a record that shows both the stated rule and what really gets signed.

The practice profile in Anthropic's commercial-legal plugin (claude-for-legal repository) holds both. For clauses such as limitation of liability, it lists a standard position, acceptable fallbacks, never-accept positions and accepted carveouts. Fallbacks come from what signed agreements show the team actually accepts. A note then records any delta between stated and actual positions found in the seed documents, the templates and signed agreements shared during setup. The template's example reads: "Stated standard is a 12-month cap. 3 of 5 reviewed agreements closed at 24 months. Treating 24 months as an acceptable fallback."

Governing law and venue are organized differently, with options sorted into Preferred, Acceptable, Escalate and Never lists.